A privacy counsel's configured list of regimes includes one that is not among the familiar four for finance, health, education and children's services. She wonders whether the weekly drift check simply skips it.

It does not. The policy-monitor skill in the privacy-legal plugin of Anthropic's claude-for-legal repository has an entry for "VPPA / CPNI / DPPA / other sectoral" regimes alongside GLBA, HIPAA, FERPA and COPPA. When the `## Regulatory footprint` section of the plugin's config includes such a regime, the sweep compares practice against that regime's specific notice or consent regime. It flags processing activities that the regime restricts and that aren't reflected in the configured notice. This comparison happens in addition to the website policy check, because a sector-specific notice is required separately and the website policy does not stand in for it.